**The four states of a customer-managed encryption key on Claude**

Customer-managed encryption keys (CMEK) split responsibility between two places. The key itself stays in your own key management service (KMS). Claude stores only a record that points to that key. Because these are separate objects, removing the key from the KMS and removing the record from Claude are separate actions with separate consequences.

A CMEK key is always in one of four states:

- **Not attached:** the starting state.
- **In use:** Claude reads and writes your data.
- **Unavailable:** requests fail.
- **Deleted:** Anthropic can't recover your data.

The first transition goes one way. When you attach the key to a workspace, or add it to the organization on Claude Enterprise, it moves from not attached to in use. From then on it can be neither removed nor replaced, and it protects data written after it takes effect.

The path between in use and unavailable runs in both directions. Disabling the key, or removing Anthropic's access to it, makes it unavailable within 1 hour. Re-enabling it, or restoring access, returns it to use.

Deletion can start from either in use or unavailable. Deleting the key in your KMS, scheduling it for deletion, and destroying its key material all leave Anthropic unable to recover the protected data. Anthropic holds no copy of your key, so it cannot reverse any of these three actions.